**Q: Our validator insists that Slack workspace IDs begin with `T`, and it just rejected one beginning with `E` from the Claude Tag API. Bad data?**

The data is fine and the validator is too strict. Slack's own workspace ID starts with `T`, or with `E` for an Enterprise Grid. Slack's API calls a workspace a team, so this value is the team ID. In the Claude Tag API (beta, Claude Enterprise organizations only) it appears in `slack.workspace_id` and in the `slack_workspace_id` query parameter.

Your validator should also expect a second identifier for the same workspace. The Claude Tag API issues its own ID, starting with `slws_`. That one is the `id` on the workspace and the value of `slack_workspace_id` in request bodies and responses.